Fever Event Discovery can filter live entertainment events, according to its Claude marketplace listing. Four filters are named there: popularity, price, rating, and proximity. Filtering is presented alongside the plugin's search feature, which looks for events such as concerts, shows, festivals and immersive experiences offered through Fever around the world.